**Where do I find my own `api_key_id`?**

*To confirm that a plugin version came from my failed upload, I apparently need to match my key's ID. All I have is the key itself.*

Look at something you already uploaded with the same key. In Claude Platform's Plugins API, plugins and versions have a `created_by` field, and an earlier upload made with your key shows the `api_key_id` there. A plugin or version is yours when `created_by` is an `api_actor` carrying that ID. If you have no earlier upload to read it from, or if several runs share the key, also compare the version's `release_notes` with the value you uploaded. When you still cannot tell, treat the plugin or version as not yours.